Two teams at a media company on Claude Enterprise run jobs against Anthropic's Plugins API. One pulls version histories for hundreds of Plugins each night, and the other validates Plugins in its build pipeline. Kwame, who schedules both, assumed each job had its own allowance and planned to run them at the same hour.

They draw on one allowance. List Plugin Versions (`GET /v1/organizations/plugins/{plugin_id}/versions`) has a rate limit of 300 requests per minute, and all Plugins API `GET` and validation requests share it. The limit is counted for the organization the key was created in, or for the parent organization if the key has no organization of its own. Giving each team a separate key from the same organization therefore adds no capacity.

Kwame can stagger the jobs so their combined rate stays within 300 per minute, and raise `limit` (up to 1000 items per page) to need fewer requests.